**Claude apps gateway: `admin.billing_group_tag` and rollbacks before v2.1.327**

The `admin.billing_group_tag` config key in Claude apps gateway needs a waiting period when you roll back to a version earlier than v2.1.327. Follow this order:

1. Remove `admin.billing_group_tag` from the gateway configuration.
2. Redeploy the gateway.
3. Wait for `session.ttl_hours` to pass.
4. Roll back.

If you skip the wait, requests that still send a group can fail with a `400`. Those failures last until the developer's sign-in renews or the developer runs `/login` in Claude Code.